Every Tuesday night Tomás rolls out new pods on his team's Kubernetes cluster, and some coding sessions get cut off. He wants those cut-offs kept apart from real crashes so the on-call person isn't blamed for them.

The runner in Claude Code self-hosted environments (public beta on Team and Enterprise plans) makes that separation already. The runner executes cloud sessions as child processes on his hosts. When it terminates a child for an operational reason that is neither a session success nor a runner fault, it increments `sessions_interrupted_total`.

A drain is one such reason, and a Kubernetes rolling restart that sends `SIGTERM` is an example of a drain. Another is a session that hit its `--kill-session-after-min` limit and was still on the runner when the `SELF_HOSTED_RUNNER_MAX_LIFETIME_GRACE_MS` grace window ran out. Tomás can chart `sessions_interrupted_total` beside his deploy times and leave crashes to `sessions_failed_total`.